**First day with the Claude API. I have a key, but where does it go in a cURL command?**

Put the key in an environment variable named `ANTHROPIC_API_KEY`, then send it in a request header called `x-api-key`. Setting the variable takes one line in your shell:

```bash
export ANTHROPIC_API_KEY="your-api-key"
```

Replace `your-api-key` with your real key. Each cURL call to the Claude API then references the variable in the header:

```bash
curl https://api.anthropic.com/v1/messages \
  -H "Content-Type: application/json" \
  -H "x-api-key: $ANTHROPIC_API_KEY" \
  -H "anthropic-version: 2026-10-21" \
  -d '{"model":"claude-opus-5-6","max_tokens":16000,"messages":[{"role":"user","content":"Hello"}]}'
```

The shell substitutes the stored value for `$ANTHROPIC_API_KEY`, so the header carries the key while the command text only names the variable.